**Where the thinking budget goes from deprecated to rejected**

In the Opus line, the boundary sits between 4.6 and 4.7. In the Sonnet line, it sits between 4.6 and 5. Before the boundary, on Opus 4.6 and Sonnet 4.6, a fixed extended thinking budget is deprecated. After it, on Opus 4.7+ and Sonnet 5+, the Claude API has removed the budget and responds with a 400 if it is sent, as it does on Fable and Mythos 5, 5.1 and 5.2. The parameter in question is `budget_tokens`, sent as `thinking: {type: "enabled", budget_tokens: N}`.